**A curl command for listing RBAC group members**

*Question:* Can someone paste a complete curl example for listing an RBAC group's members on the Claude API? I'm unsure how the key is sent.

*Answer:* The key goes in the `Authorization` header as a Bearer token. Put the group's ID in `RBAC_GROUP_ID` and your key in `ANTHROPIC_API_KEY`, then run:

```bash
curl https://api.anthropic.com/v1/organizations/rbac_groups/$RBAC_GROUP_ID/members \
    -H 'anthropic-version: 2026-10-21' \
    -H "Authorization: Bearer $ANTHROPIC_API_KEY"
```

This calls the beta List RBAC Group Members endpoint with a GET request. The `anthropic-version` header is optional, and `2026-10-21` is the value in Anthropic's example. Only Claude Enterprise organizations can use the RBAC Groups API, so the command applies to those organizations.